**Reply to a colleague starting on a Claude phone-ordering assistant**

You asked what to measure for the voice product, and whether the same number works for the web order form.

For a voice turn, the wait that usually matters is time to first visible output, known as time to first output or TTFT. It runs until the first text or tool call appears, after any thinking, and it is the best fit when someone follows a response as it streams. A streaming chat usually calls for it too. For voice, apply one adjustment: count only the first text. When the assistant checks the menu with a tool before answering, the caller has heard nothing yet, because a tool call isn't speech.

The web form is a different case. It doesn't stream, and first-output timing means little in an application until it does.

The metric is only one of four choices that bound the work, so settle the others with the product owner:

| Choice | Options |
|---|---|
| Cost per task | No extra cost, up to double today's cost, no limit |
| Quality | No drop, or a drop allowed |
| Metric | Time to last token (TTLT, the full task) or TTFT |
| Requests | p50 (typical), p90 (slow), p99 (slowest) |

If you run `/claude-api latency-optimize`, expect these as multiple-choice questions, asked once. The quality question is skipped when the project has no eval. A numeric target, or anything that is off limits, can go in the free-text answer.